`betas`, `system` and `context_management` are the three arguments that set up this pairing in the Anthropic Python SDK. `betas` opts in to the threshold compaction beta, the `compact_20260112` edit has the Claude Messages API summarize older context at a token trigger, and `cache_control` on the system text block caches the system prompt separately from the conversation.

```python
client = anthropic.Anthropic()
messages = [{"role": "user", "content": "Help me plan a database migration"}]
response = client.beta.messages.create(
    betas=["compact-2026-01-12"],
    model="claude-opus-5-6",
    max_tokens=16000,
    system=[
        {
            "type": "text",
            "text": "You are a helpful database assistant...",
            "cache_control": {"type": "ephemeral"},
        }
    ],
    messages=messages,
    context_management={"edits": [{"type": "compact_20260112"}]},
)
```